**Q: After a timeout I hand Claude the text "command did not finish" as ordinary tool output. The wording makes the failure obvious, so that's sufficient, isn't it?**

Add the error flag too. For the Claude API bash tool, a timeout message should go back as an error `tool_result`, the block your application uses to answer Claude's `tool_use` request. Setting `is_error` to `true` is what marks the tool call as failed. The block goes in a `user` message:

```json
{
  "role": "user",
  "content": [
    {
      "type": "tool_result",
      "tool_use_id": "toolu_01A09q90qw90lq917835lq9",
      "content": "Error: command did not finish within 30 seconds",
      "is_error": true
    }
  ]
}
```

The `tool_use_id` is the `id` of the `tool_use` block that requested the command, and `content` holds the message your timeout code produced.